**Q: In Python I give Claude a dict with `role` and `content`. What's the equivalent of that user message in C# and Go?**

The plain object `{"role": "user", "content": "..."}` is the form used by the Anthropic Python and TypeScript SDKs. The C# SDK has a type for it, `UserMessageParam`, with a `Content` property:

```csharp
Messages =
[
    new UserMessageParam { Content = "Explain tides briefly." },
],
```

The Go SDK builds the message in two layers. `anthropic.NewTextBlock` wraps the text, `anthropic.NewUserMessage` wraps that block, and the result goes inside a `[]anthropic.MessageParam` slice:

```go
Messages: []anthropic.MessageParam{
	anthropic.NewUserMessage(anthropic.NewTextBlock("Explain tides briefly.")),
},
```

Neither snippet spells out a `role` field the way the Python dict does. Both snippets sit inside the Messages API request parameters: `MessageCreateParams` in C# and `anthropic.MessageNewParams` in Go.